**The text content block in cURL and `ant` responses**

The text content block of a Messages API response is where the schema-matching JSON appears when a cURL or `ant messages create` request uses Claude structured outputs, the feature that makes the reply follow a JSON schema. With `claude-opus-5-6` and a schema requiring `name`, `email`, `plan_interest` and `demo_requested`, that block holds JSON like this:

```json
{
  "name": "John Smith",
  "email": "john@example.com",
  "plan_interest": "Enterprise",
  "demo_requested": true
}
```